Preserved thinking adds a step when you restart a Claude API message thread (beta) with a different `system` or `tools` value. On a model with preserved thinking, that change invalidates the `thinking` and `redacted_thinking` blocks already in the conversation. Sending them can return a 400 error that reads "bound to a different conversation". Remove both block types from the new create request and from any later replay. The cost is that the model answers without its earlier reasoning.